`/compare-channels` is a command included in the Windsor.ai for Paid Media plugin for Claude, made by Windsor.ai. It compares four measures by ad platform: spend, conversions, cost per conversion and ROAS (return on ad spend). The comparison sets the current period against the previous one, so each platform's figures appear for both periods.